An independent record label lets an agent sort the demo submissions that arrive by email, and it keeps the label's roster list and submission rules in persistent notes. Anyone can send an email, and some messages may hide instructions aimed at the agent.

That exposure matters for memory stores, the beta Claude Managed Agents feature that carries text documents across sessions. A store attaches with `read_write` access unless told otherwise. If the agent handles untrusted input, such as user-supplied prompts, fetched web content or third-party tool output, a successful prompt injection could plant malicious content in the store. The harm then outlasts the session, because later sessions read that content as trusted memory.

The roster and rules never need editing by the agent, so attach them with `"access": "read_only"`. The same setting suits reference material, shared lookups and any other store the agent has no reason to modify.